**Archiving what the model actually read**

A product-review aggregator wants to save the text of each page Claude retrieved, with its time of retrieval, without downloading it again. A Messages API response using the web fetch tool already holds this. A `server_tool_use` block named `web_fetch` records the requested URL, and a `web_fetch_tool_result` block follows, its `tool_use_id` matching the first block's `id`.

```json
[
  {"type": "server_tool_use", "id": "srvtoolu_01234567890abcdef",
   "name": "web_fetch", "input": {"url": "https://example.com/article"}},
  {"type": "web_fetch_tool_result", "tool_use_id": "srvtoolu_01234567890abcdef",
   "content": {
     "type": "web_fetch_result",
     "url": "https://example.com/article",
     "content": {
       "type": "document",
       "source": {"type": "text", "media_type": "text/plain",
                  "data": "Full text content of the article..."},
       "title": "Article Title"
     },
     "retrieved_at": "2025-08-25T10:30:00Z"
   }}
]
```

The archive stores `url`, `title`, `data` and `retrieved_at`. The `text` and `text/plain` values apply to text pages, while PDFs arrive as base64-encoded data.